Ines maintains a Rails application and has a single AI job in her GitLab pipeline. Depending on the day, she edits its instructions by hand so that it either reviews code or tidies it up, then edits them back.

With Claude Code for GitLab CI/CD, a beta integration maintained by GitLab, she can stop switching. Custom prompts passed through the `-p` flag carry task-specific instructions, and different jobs can use different prompts, for example for review, implement or refactor tasks. She defines one job per task (installation steps and trigger rules omitted):

```yaml
claude-review:
  stage: ai
  script:
    - claude -p "Review this MR"

claude-refactor:
  stage: ai
  script:
    - claude -p "Refactor the duplicated helper code"
```

Rules that apply to the whole project, such as coding standards, belong in the repository's `CLAUDE.md` file, which Claude reads during runs.